Thousands of batched Claude requests searching the web at once could drain an organization's web-search rate limit. The Message Batches API guards against that on its own, slowing the searches for each organization and retrying throttled requests without any developer code. A huge search-heavy batch may therefore take more time to complete. The tool subject to this throttling by the batch worker is the `web_search` server tool.